Delaying the work that follows a customer's approval can cost you the link, because the value your back end must redeem has a short life. In the Linked billing beta on Claude Platform, that value is the authorization code, and it expires after 5 minutes, so the exchange should happen at once. Have the stored PKCE code verifier ready, reuse the redirect URI from your pushed authorization request to `auth.claude.com`, and include a client assertion.